Developer API keys and Admin API keys serve separate jobs on Claude Platform. The Developer API key calls Claude: you create it in the Claude Console, and it travels as a secret with each request. The Admin API key is for managing an organization. A Developer key is a good fit for a tool that needs one, or for a server where no identity provider is available. In other cases you might not need a key, since some authentication methods work without one.